**Writing a typed struct for the token response from signing in with Claude. Which fields should be optional?**

Make three of them optional. `id_token` is returned only when `scope` includes `openid`. It's also the only field in the response that identifies the person, so request `openid` whenever you need to know who signed in. `refresh_token` comes back only when the sign-in included the `offline_access` scope, which requires turning on **Offline access** on the app's **Permissions** tab first. `refresh_token_expires_in` gives the seconds until the refresh token expires, and it's absent whenever there's no `refresh_token`. Signing in with Claude is a Beta Service, so the parameters can change during the beta.